To have Claude Code open in fullscreen rendering (a research preview) from launch, without typing a slash command in the conversation, set an environment variable before the CLI starts. Should you want the classic renderer during a session whose shell has that variable set, running `/tui default` still takes you there. The variable is `CLAUDE_CODE_NO_FLICKER`, and the launch line is:

```bash
CLAUDE_CODE_NO_FLICKER=1 claude
```